Players of a city-building game share mod settings in forum posts, and each mod invents its own option names. A fan-site developer currently has Claude cram them into a single string like `taxRate=12;night=off` and splits it by hand, which breaks whenever a value contains a semicolon.

An open-ended object won't work with structured outputs on Claude Platform, because `additionalProperties` must be `false` and Claude can return only listed keys. When the keys aren't known in advance, the pattern is an array of pairs:

```json
{
  "type": "array",
  "items": {
    "type": "object",
    "properties": {
      "key": { "type": "string" },
      "value": { "type": "string" }
    },
    "required": ["key", "value"],
    "additionalProperties": false
  }
}
```

The option name becomes data in `key`, and its setting goes in `value`. The site's own code can then fold the list into a lookup table.